The "Hard rule" appears in two Anthropic system prompts for the beta advisor tool: the alternative Haiku coding prompt and the Opus checkpoint. It tells the executor model that its first `write_file`, `edit_file` or state-changing bash call on a task must be preceded by an advisor call, in the same or an earlier turn. Being a checkpoint and not a difficulty judgment, it covers one-line edits too. Read-only orientation commands (`ls`, `cat`, `grep`, `find`) do not count as state-changing.